**What does the Claude Agent SDK Resume Generator demo output?**

*PDF? Markdown? How long is it?*

It outputs a Word document. The Resume Generator demo in the anthropics/claude-agent-sdk-demos repository produces a professional resume as a `.docx` file, and the resume is one page long. The content comes from web research into the person you name when you start the demo, covering their current role, past experience, education and skills. After a run, you will find the single-page file at `agent/custom_scripts/resume.docx`. The demo builds it with the `docx` library, by generating a JavaScript file and then executing that file.